**README for a committed eval directory (template)**

This eval for our Claude-powered app was created with `/claude-api build-eval`. Replace `<flow>` with the flow's name throughout.

*Files you will not find in Git.* Derived and bulk output is ignored on purpose:

```gitignore
**/traces/
report.html
state.json
trajectory/
```

*Getting the report.* Because `report.html` is ignored, each teammate builds it locally. The lite report builder ships with the claude-api skill, not with this repository. Run any `/claude-api` command first, which extracts `shared/evals/report/build-report-lite.mjs` together with the guides. Then run the builder with `node`, using the "Base directory for this skill" shown when the skill loaded:

```bash
R="<base directory>/shared/evals/report"
B="$R/build-report.mjs"; [ -f "$B" ] || B="$R/build-report-lite.mjs"
node "$B" .claude/hillclimb/<flow>/
```

The second line picks the full viewer if it exists and falls back to the lite builder otherwise.

*Removing the dependency on the skill.* If we want this eval to stand entirely on its own, we can place a copy of `build-report-lite.mjs` in the committed eval directory. It is a 15 KB file with no dependencies.

*How the eval was committed.* The files were staged, the `.gitignore` lines above were written, and the commit message states two things: the name of the flow and its baseline score. Look in the Git log for that message to find the starting number.